**Q: I'm new to this and trying to figure out what Anthropic actually suggests using Claude for. Does their overview page break it into categories?**

A: It does. The Claude product overview page at claude.com/product/overview numbers three ways to give Claude more. The first, "Take tasks off your desk," covers mining data, pulling information together or making a first draft, so the user gets time back to make a call. The second, "Turn ideas into something real," describes bringing a half-formed idea and getting back a polished deck, a working prototype, a financial model, or a draft the user can edit and put their name on. The third, "Extend what you can do," is about building on ideas, clarifying problems, uncovering insights, expanding logic and taking on work the user couldn't get to before.